**Opening a chat session with the Spring AI MCP example**

An interactive chat session is what appears once the Java Spring AI chatbot for the Model Context Protocol (MCP) is running, and two launch routes lead there. One runs the application with Maven, and the other runs the jar in the `target` directory with `java -jar`. The build step that produces the application is `./mvnw clean install`.

```bash
# Route 1: Maven
./mvnw spring-boot:run

# Route 2: the jar
java -jar ./target/ai-mcp-brave-chatbot-0.0.1-SNAPSHOT.jar
```